A staff engineer, Luis, has been asked to teach the company's coding agent how the payments repository works. He has no time to write a guide from scratch and wonders what he could hand to an LLM as raw material.

He can have the LLM synthesize an Agent Skill, reusable instructions in a `SKILL.md` file, from project artifacts that already exist. Good material includes:

- Internal documentation, runbooks and style guides
- API specifications, schemas and configuration files
- Code review comments and issue trackers, which capture recurring concerns and what reviewers expect
- Version control history, especially patches and fixes, which shows patterns through what actually changed
- Real-world failure cases and how they were resolved

All of these are specific to his project, which is what matters; generic references don't carry the conventions and edge cases that make a skill valuable.